**Q: OCSF mapping for `org_security_control_attestation_updated`: documented, or do I design it myself?**

It's documented. Anthropic's "Map Security posture events to OCSF" explains how Security posture events from the Compliance API map to the Open Cybersecurity Schema Framework, so begin there.

The input to that mapping is the activity you read from the Activity Feed at `GET /v1/compliance/activities`. It includes `control` (the security control, one recommended setting or practice), `action` (what happened to the control's attestation, such as `attested`), `status` (the attestation's value, such as `accepted_risk`), `actor`, `created_at` and `id`. Mapping doesn't replace the collection rules: keep the 4-hour and daily 15-day re-reads for late activities, and deduplicate on `id`.